**I've heard a Claude Code session stops accepting new subagents once it has spawned 200. Do I need to restart long sessions to get around that?**

No restart is needed on Claude Code 2.1.224 or later. Earlier versions had a cap of 200 subagent spawns per session, and that release removed it, so a long-running session no longer refuses new agents because of how many it has already started. Subagents are not unlimited in every respect, however. The concurrency limit and the depth limit both still apply. Only the running total per session was lifted.